**Keeping Managed Agents work alive when a webhook delivery times out (Python)**

*My handler awaits the session work inline. How do I stop a dropped connection from canceling the item halfway through?*

Put the work in its own task with `asyncio.create_task`, then await it through `asyncio.shield(task)`. The shield means a dropped or timed-out delivery doesn't cancel the work item. Anthropic's sample handler for self-hosted Claude Managed Agents workers (beta) follows this shape, where `run_queued_work()` is the coroutine that drains the queue:

```python
task = asyncio.create_task(run_queued_work())
inflight.add(task)
task.add_done_callback(inflight.discard)
try:
    await asyncio.shield(task)
except asyncio.CancelledError:
    return {"status": "shutting down"}, 503
return {"status": "ok"}, 200
```

Finished work returns 200 "ok", and `asyncio.CancelledError` returns 503 "shutting down". The `inflight` set records running tasks so that a shutdown hook can cancel them deliberately.